Leaving a member out of an agent's multiagent config in the Claude Managed Agents beta does not always turn it off. With the type `multiagent_20261001`, an omitted `workflows` or `subagents` is enabled, so switching one off takes an explicit `{"type": "disabled"}`. The one member that is off when omitted, and that needs a `model` whenever it is enabled, is `advisor`.

```json
{
  "multiagent": {
    "type": "multiagent_20261001",
    "workflows": { "type": "disabled" }
  }
}
```